A release manager, Kwame, listed a changelog-writing skill inside his release-notes role. When he launched that role as one of several cooperating Claude sessions, the skill list seemed to have no effect. He tried switching from the agent panel view to separate panes, with the same result.

Changing the display won't help. In Claude Code's agent teams, where a lead session spawns teammate sessions, Claude Code doesn't apply a subagent definition's `skills` field to a teammate in either display mode, in-process or split-pane. The teammate loads skills from the project and user settings instead.

Kwame's fix is to make the changelog skill available through his project or user settings rather than relying on the definition's `skills` field. Agent teams are an experimental feature, disabled by default and turned on with `CLAUDE_CODE_EXPERIMENTAL_AGENT_TEAMS=1`.